**A conversation about how Claude Haiku 4.5 knows its remaining space**

*Priya:* My agent on Claude Haiku 4.5 works through screenshots with tools. Does it have to guess how much room is left?

*Tomás:* No. That model has context awareness, meaning that it tracks its remaining context window throughout the conversation. Claude Sonnet 4.5 is the only other model with it, and that one is retired on Anthropic-operated platforms, while partner-operated platforms keep their own schedules.

*Priya:* Where does the information come from?

*Tomás:* The Claude API inserts two tags. The first goes into the system prompt of each request and gives the total:

```xml
<budget:token_budget>200000</budget:token_budget>
```

*Priya:* Why 200000?

*Tomás:* The budget is the context window available to your request, and both models have 200k tokens. The second tag follows every tool call:

```xml
<system_warning>Token usage: 35000/200000; 165000 remaining</system_warning>
```

Before the semicolon you have tokens used over the total. After it comes what is left, here 200,000 minus 35,000.

*Priya:* Are my screenshots outside that count?

*Tomás:* They're inside it. These budgets include image tokens.

*Priya:* What do I switch on?

*Tomás:* Nothing. It is automatic, and you never send either tag yourself.

*Priya:* Suppose I move to some other model.

*Tomás:* Apart from those two, no model receives the tags. To give a model an explicit budget, use task budgets, which are in beta, on a model that supports them.